A mean confused with a sum can make an unchanged Claude-powered app appear to have leapt forward on its eval. Aggregation errors of this kind look exactly like a real breakthrough, so an aggregate field in a manifest is not a safe basis for the score you report. The `/claude-api hillclimb` workflow, which improves an app through repeated runs of a fixed eval, goes back to the raw data. The reported figure is calculated afresh from the individual per-instance values, which are stored in `results.jsonl`.